Version 2.0.0 of `ant`, Anthropic's command-line interface (CLI) for the Claude API, is the first CLI release to use API version `2026-10-21`. Upgrading to 2.0.0 is how a CLI user switches from `2023-06-01` to the new version. The Homebrew command does not change with this release, and neither do the release downloads, so people who install by either route keep using it as before.